**Q: Code execution tool on the Anthropic API: what is it?**

It is a tool, announced in public beta on May 22, 2025, that gives Claude the ability to run Python code in a sandboxed environment and produce computational results and data visualizations. Anthropic presented it as one of four features for building agents together with Claude Opus 4 and Sonnet 4. In Anthropic's description, the tool turns Claude from a code-writing assistant into a data analyst that can iterate on visualizations, clean datasets and derive insights directly within API calls.